A platform engineer at a game studio wants all 60 developers to have the same code-review plugin in their terminals, drawn only from marketplaces that the studio approves. So far she has posted install instructions in a chat channel and asked the organization's Owner to mark the plugin **Required** in **Organization settings**.

For the Claude Code command line, the tool that fits is Claude Code managed settings. Plugin availability in **Organization settings**, on Team and Enterprise plans, decides which plugins members can use in claude.ai and Cowork, while plugin policy for the command line is controlled separately. With managed settings, the organization can allowlist marketplaces, force-install plugins, and turn account sync on or off for the command line. The engineer would allowlist the approved marketplaces and force-install the code-review plugin there, which replaces the instructions in the chat channel.